Async tools alter the default tool-calling pattern in Anthropic's Messages API and Claude Managed Agents. In the default pattern, Claude waits for the result of every tool call before it continues. When async tools are in use, the developer's application can tell Claude that a result is coming later, which frees Claude to move on to other work. At the December 9, 2026 launch this was supported on Claude Opus 4.8 and newer models.